**Do project grouping limits apply when I only filter?**

*I heard project reports in the Usage and Cost Analytics API have tight date range limits. My request just narrows results to one project with `claude_project_ids[]`. Am I affected?*

Not by those limits. In the project reporting beta (header `analytics-usage-cost-2026-08-24`), the limits on grouping cover requests that group by project, by project tag, or by both. A request that merely filters by project or project tag is outside them.

Adding a grouping like either of these brings the limits into play:

```
group_by[]=claude_project_id
group_by[]=tags.claude_project[cost_code]
```

The limits then restrict the longest range and the number of project tags you can group by. A request that breaks one returns a `400` error.